**Why would the Claude API report only `model_binding_mismatch` when I know that the same request also rewrote an old message?**

The order of the two preserved-thinking checks explains it. The model check comes first: can the model named in this request read blocks from the model that produced them? If you switched down from Claude Fable 5.1 to an older model that can't, each such `thinking` block is dropped right there and reported as `model_binding_mismatch`. The prefix check, which looks for changes to the earlier conversation, never gets to judge those blocks. Setting `prefix_mismatch_behavior` to `"error"` changes nothing here, because the model check has no error setting and the request returns 200. Your rewrite has been hidden for this one request and remains in the history.